Owen builds websites for local shops and hosts his own mail server. He clicked "Continue with email" on the Claude Console login page, but the login message never showed up in his inbox. There are four things for him to do. First, he should look in his spam and junk folders for emails from @mail.anthropic.com. Second, he should check his server's quarantined emails, meaning messages that the server has held back. Third, he should whitelist @mail.anthropic.com in his email settings, which marks that sender as allowed. Finally, he should try logging in to the Claude Console again after a few minutes. People on business, government, or .edu addresses may also need their IT department's help.